**Timeline: Anthropic's security guidance and commitments around December 2026**

**April 2026.** Anthropic recommended adding AI code review to CI and blocking merges on high-confidence security findings.

**December 5, 2026.** By this date Claude models had surfaced 60,727 candidate vulnerabilities in open-source software. Maintainers had received reports from Anthropic on 5,279, and patches covered 1,424. Anthropic later said that progress in Project Glasswing was limited by how quickly vulnerabilities could be verified, disclosed, and patched.

**December 2026, before the 18th.** The US government urged organizations to move to NIST's post-quantum standards as soon as possible. Anthropic, with others in the industry, strongly supported the guidance.

**December 18, 2026.** Cybersecurity Lead Michael Moore published "Seven security projects for defenders to start now," each project with a first step.

- The fifth project builds on the April advice by making an agent's security review mandatory on every pull request. That covers pull requests written by other agents, as well as infrastructure as code and pipeline configuration. The rollout starts in advisory mode on a few repositories, continues with tuning until developers trust the findings, and ends with a required check that has a logged path for exceptions. Its first step is to run the review against the pull requests behind the last 10 vulnerabilities found in a team's own code.
- The seventh project accelerates the move to post-quantum cryptography (PQC). Its first step is to name an owner for the PQC migration and begin an inventory of both signatures and key exchange.

**First half of 2027 (planned).** Anthropic's joint statement with OpenAI set out a plan to move Anthropic's own PQC migration up to this period, with critical systems finishing earlier.